To define a rule that blocks on the stop event, one example in the hookify plugin (from Anthropic's claude-plugins-official repository) puts its settings in YAML frontmatter and its message in the markdown that follows. Four settings come first, and a `conditions` list comes after them:

```markdown
---
name: require-tests-run
enabled: false
event: stop
action: block
conditions:
  - field: transcript
    operator: not_contains
    pattern: npm test|pytest|cargo test
---

**Tests not detected in transcript!**
```

The bold line is the start of the body, which is displayed on a match. As the first setting shows, this example is the rule `require-tests-run`.